The `Read` hook of Claude Code's agents-md mod applies three tests before attaching a nested `AGENTS.md`, meaning one in a directory between the project root and the file read. The file must not yet have been given to that agent loop, must not already be among the context's instruction files (by path or, for a project file, by text), and must not be claimed or imported by a `CLAUDE.md` of the same directory. Each file is attached once per loop and conversation. The context's recomputation after a compaction or `/clear` starts the count over.